Can a breaking change reach users of the Anthropic Go SDK without a new major version? It can, when the change is not expected to affect the vast majority of users in practice. In that case it may ship in a minor release. This Go library for the Claude API treats backward compatibility as a serious commitment, and this allowance is one of its departures from the SemVer 2.0.0 (semantic versioning) conventions it generally keeps.